Viktor is running a workshop where attendees bring Windows, Mac and Linux laptops. Everyone has just edited the Model Context Protocol (MCP) server configuration of Claude for Desktop, and he needs a slide telling each group how to shut the app down for real, because closing the window doesn't quit it and the changes wouldn't apply.

The method for fully quitting Claude for Desktop differs by platform:

- **Windows:** right-click the Claude icon in the system tray and select "Quit" or "Exit". The icon may be tucked into the "hidden icons" menu.
- **macOS:** press Cmd+Q, or select "Quit Claude" from the menu bar.
- **Linux:** right-click the Claude icon in the system tray and select "Quit", or use a terminal:

```bash
pkill -f claude-desktop
```

Attendees then start the app again to complete the restart.